**Which vendor bills get proposed first**

Past-due bills go to the front of a proposed payment batch, each marked with how late it is and whether the vendor relationship is at risk. Next come bills that carry an early-pay discount worth taking. After those are the bills that fall due inside the run window, which normally covers the next 7 to 14 days. Any bill that fits none of these three groups is held. Claude is given this four-tier ordering by the ap-processor skill in Anthropic's Small Business plugin.